The `skills` field on a Claude Managed Agents agent supplies customized "best-practices" context. That context is delivered with progressive disclosure. The field is an array given to `agents.create()` along with the rest of the agent's configuration, it is optional, and it can hold up to 500 skills. It is distinct from `tools`, which declares what the agent can call, and from `mcp_servers`, which declares connections to third-party services.